A connection to `mcp.ortex.com` is provided in the Claude marketplace by a connector called Ortex. It comes bundled with a pair of skills: `ortex-short-analysis` for reading short-selling signals, and `get-started` for introducing the plugin to the user. Together, the connector and the two skills form the contents of the ORTEX plugin, which brings ORTEX's stock and financial data inside Claude.